**`receive_response()` on `ClaudeSDKClient` (Python Agent SDK)**

`receive_response()` is the `ClaudeSDKClient` method that reads one of Claude's responses in the Python Claude Agent SDK. Each loop over it stops after the next `ResultMessage`, the message that ends a response, so you start a new loop for every response. The client keeps the conversation's context from one message to the next.

```python
async with ClaudeSDKClient() as client:
    await client.query("Explain in two sentences what a message queue does.")
    async for message in client.receive_response():
        print(message)

    await client.query("In one sentence, what is a prime number?")
    async for message in client.receive_response():
        print(message)
```